Hyun-woo builds monitoring dashboards for her company's Claude Code usage. She wants one chart separating short-lived cached prompt writes from long-lived ones, and she wants her traces to carry standard attribute names.

Claude Code 2.1.300 extended its OpenTelemetry output in both directions. The `api_request` event gained `cache_creation_5m_tokens` and `cache_creation_1h_tokens`, which split cache writes by lifetime. Plotting the two fields as separate series gives Hyun-woo her chart.

Trace spans also gained attributes from OpenTelemetry's GenAI semantic conventions, a shared naming scheme for telemetry about generative AI. Examples include `gen_ai.provider.name`, `gen_ai.conversation.id`, `gen_ai.tool.name` and `error.type`. With these she can, for instance, group spans by conversation, filter them by tool, or sort failures by error type.